A product designer has a finished bracket model and wants to compare several wall thicknesses to see how the mass changes. A colleague at the next desk has only a sketch on paper and hopes the same tool will draw a new part for him.

In the Claude for Manufacturing plugin, the `design-space-explore` skill serves the designer. It works on variants of an existing CAD model: it reads the model's parameters, applies parameter sets (each one a set of values the model is regenerated against), reads properties such as mass and volume, and creates variant documents. The colleague's request falls outside it, because `design-space-explore` never designs from scratch. The plugin's create-from-scratch calls belong to step 7 of the `rfq-to-quote` skill, where they build an estimating model for a quote.